`bump-plugin-shas` is a GitHub composite action in the `anthropics/claude-plugins-community` repository that refreshes the pinned commit SHAs of external entries in a plugin marketplace's `marketplace.json`. It exposes three outputs: `bumped`, `skipped` and `pr-url`. The first lists the entries that were moved to a new SHA, the second lists the entries that were passed over along with a reason for each, and the third gives the address of the pull request that carries the bumps.